An unverified Zoom Team Chat endpoint is open to fake webhooks, since anyone can send requests to it that pose as Zoom events. To close that gap, the Zoom plugin's webhook guide (partner-built, in Anthropic's knowledge-work-plugins repository) places the signature check on the first line of the route, ahead of all event handling:

```javascript
app.post('/webhook', (req, res) => {
  verifyZoomWebhookSignature(req);
  // ... handle event
});
```

The function doing that check, by comparing a computed HMAC-SHA256 against the `x-zm-signature` header, is `verifyZoomWebhookSignature`.